**Q: Where exactly do the four cache markers go in a Claude Python SDK call with tools, instructions, documents and chat?**

For Claude prompt caching with four breakpoints, add `"cache_control": {"type": "ephemeral"}` to the last tool, to both text blocks of a `system` list (instructions, then knowledge base documents), and to the text block of the final user message:

```python
client = anthropic.Anthropic()

response = client.messages.create(
    model="claude-opus-5-6",
    max_tokens=1024,
    tools=[
        {
            "name": "get_document",
            "description": "Retrieve a specific document by ID",
            "input_schema": {
                "type": "object",
                "properties": {"doc_id": {"type": "string"}},
                "required": ["doc_id"],
            },
            "cache_control": {"type": "ephemeral"},
        },
    ],
    system=[
        {
            "type": "text",
            "text": "You are a helpful research assistant...",
            "cache_control": {"type": "ephemeral"},
        },
        {
            "type": "text",
            "text": "# Knowledge Base Context...",
            "cache_control": {"type": "ephemeral"},
        },
    ],
    messages=[
        {
            "role": "user",
            "content": [
                {
                    "type": "text",
                    "text": "Tell me about the Perseverance rover.",
                    "cache_control": {"type": "ephemeral"},
                }
            ],
        },
    ],
)
```

The texts are shortened here. Any additional tools go before the marked one, and earlier turns go before the final user message.